**Designing a state machine for Claude's stream: which transitions are legal?**

*Writing a strict parser for Messages API streaming. I want to know what may follow what.*

A streamed Claude Messages API response goes through four stages in a fixed sequence:

1. `message_start` opens the stream with a `Message` object whose `content` is empty.
2. Content blocks follow. Each one has a `content_block_start`, then any number of `content_block_delta` events (zero is allowed), then a `content_block_stop`.
3. At least one `message_delta` arrives, and possibly several. These report top-level changes to the final `Message`.
4. `message_stop` closes the stream.

A strict parser should also tolerate `ping` events, which can appear any number of times, and should handle unknown event types gracefully, since new ones may be added.